**`media_stripped`: rules for images and documents**

`media_stripped`, with kind `blocks_removed` or `blocks_modified`, reports that a Claude API client dropped, downsized or swapped for a placeholder an image or document in an earlier turn, breaking preserved thinking. Three rules address it:

- Downscale images at ingestion.
- Reserve `file_id` for bytes that would drift.
- Where a cap on user-turn media is unavoidable, strip deterministically to cap-minus-headroom, meaning a level below the cap.

The third rule does not remove the break, because each crossing of the cap remains an edit.